**Moving tool-using agents to Claude Opus 5.6**

An agent built on the Messages API runs a loop: the model requests a tool, a result comes back, and the conversation continues. Four migration checks for Claude Opus 5.6 concern that loop, and they differ in who needs them.

The first concerns agents that mix two kinds of tools. If a single application uses both server tools and client tools, its tool loop needs a check before the move to Claude Opus 5.6. This holds whichever model the application runs on today.

The second concerns replies that contain no text. Some applications have the model deliver its answer through a tool. Code of that kind must handle a Claude Opus 5.6 response that has no text in it, and again the starting model makes no difference.

The third applies to agents that use context editing. For these, confirm that the agent saves its tool results. The check covers migrations from Claude Opus 5.5, Opus 5, Opus 4.8, Opus 4.7, Opus 4.6, Opus 4.5, Opus 4.1, Sonnet 5.5 and Sonnet 5. Claude Sonnet 5.6, which is also a possible starting model, is not on that list.

The fourth is the narrowest. Code that comes from Claude Opus 4.5 or Claude Opus 4.1 should have its handling of tool input reviewed, meaning the way it reads the input that the model supplies for a tool call.

An agent on Claude Opus 4.5 that uses context editing, both tool kinds and tool-delivered answers therefore has all four checks to do. The same agent on Claude Sonnet 5.6 has only the first two.